**The m5-onboard skill: an overview**

m5-onboard is a skill in the cwc-makers plugin, which is published in the anthropics/claude-plugins-official repository. It automates end-to-end onboarding of an M5Stack ESP32 device that has just been plugged in, and it covers the Cardputer, Cardputer-Adv, Core, CoreS3 and Stick boards. The workflow detects the device on USB, identifies the model, flashes UIFlow 2.0 firmware and pushes a MicroPython app bundle onto the device's `/flash/` directory. After that, the device boots into user software.

The skill is meant to be used whenever a user plugs in an M5Stack or ESP32 board, wants to flash, provision or reset one, or says "m5-onboard go". Its workflow runs on macOS, Linux and Windows.

Development began on different hardware from today's default. The skill was developed against an M5Stack Basic v2.6, a board with a CH9102 bridge, an ESP32-D0WDQ6-V3 chip and 16 MB of flash, and was then generalized to cover the rest of the Core family. Its current default target is the Cardputer-Adv, which has an ESP32-S3 chip and native USB.

Installing the plugin does not supply the code that does the work. The skill ships in cwc-makers for reference, while the executable scripts and the `buddy/` app bundle live in a local clone of https://github.com/moremas/build-with-claude. The plugin's `/maker-setup` command creates that clone. Every `scripts/*.py` invocation has to be run from inside the clone's `onboard/` directory, because that location lets the option `--apps buddy` resolve to the sibling `buddy/device/` payload.